**`claude mcp add-json` for stdio servers**

`claude mcp add-json` in Claude Code accepts stdio Model Context Protocol (MCP) servers as well as HTTP ones. The JSON sets `type` to `stdio` and uses the `command`, `args` and `env` fields. In this example the server is named `local-weather`, its command is `/path/to/weather-cli`, its arguments are `--api-key` and `abc123`, and its environment sets `CACHE_DIR` to `/tmp`:

```bash
claude mcp add-json local-weather '{"type":"stdio","command":"/path/to/weather-cli","args":["--api-key","abc123"],"env":{"CACHE_DIR":"/tmp"}}'
```